A manufacturer on Claude Enterprise has built plugins for its procurement, support, and engineering staff. An administrator tracks them in a spreadsheet, and new versions are released by hand. The tooling team wants its build pipeline to take over.

The Plugins API is made for this. Claude Enterprise organizations can use it to inventory their plugins, publish new versions from their own pipelines, and control who can use each plugin. The inventory replaces the spreadsheet, the pipeline publishes releases, and access control keeps the procurement plugin with procurement staff.

The API left beta on December 14, 2026, and no longer requires this beta header:

```
ce-plugins-2026-09-01
```

One requirement comes with leaving it off: a request without the beta header must include a valid `anthropic-version` header. If the team writes raw HTTP calls in its pipeline, each one needs `anthropic-version`.